**To start an engagement in Zoom Contact Center I just POST to the same path I list them from, correct?**

No, the two paths differ by one letter. Starting an engagement uses the singular path, and listing engagements uses the plural one:

```
POST /contact_center/engagement    Startworkitemengagement
GET  /contact_center/engagements   listEngagements
```

`Startworkitemengagement` is the operation ID for starting an engagement, and `listEngagements` is the ID for the list call. The Contact Center endpoint inventory in the partner-built Zoom plugin for Claude shows both under the Engagements tag, and that tag lists only GET for `/contact_center/engagements` itself. Both paths are relative to `https://api.zoom.us/v2`.